The `url` key under `inference.gateway` (`CMA_INFERENCE__GATEWAY__URL`) receives model calls from a self-hosted Claude Managed Agents server that uses the `gateway` provider, and its shape follows `inference.gateway.format`. That format is `anthropic-messages`, `bedrock-invoke`, or `vertex-raw-predict`. Under `bedrock-invoke` and `vertex-raw-predict`, the text `{model}` marks the spot for the model ID. `vertex-raw-predict` adds a stricter rule: the URL has to finish with `/{model}:rawPredict`.

```yaml
inference:
  gateway:
    format: vertex-raw-predict
    url: "https://models.example.com/vertex/{model}:rawPredict"
```